**I read that MCP prompts are "user-controlled." So the end user writes the prompt text, and my server just stores it?**

No, that reading mixes up two roles. In the Model Context Protocol (MCP), prompts are templates that a server exposes to clients, and the server defines their content. "User-controlled" describes who decides when a prompt is used, not who authors it.

Servers expose prompts with the intention that the user can explicitly select one. If your server offers a `code_review` prompt, you write the wording that asks the language model to analyze code quality, and the person using the client chooses the moment to run it. The client can pass arguments, such as the code to review, to customize the template, but the template itself comes from your server.